**Q: We haven't hooked up any connectors yet. I can still use the product-legal plugin with just files, right?**

Right. The cold-start-interview skill for the product-legal plugin, published in Anthropic's anthropics/claude-for-legal repository, says core features work with file access alone and that you don't need all the integrations. The plugin can work with three kinds of connector: a launch tracker (Jira, Linear or Asana), document storage (Google Drive or SharePoint), and Slack. Features that need a connector work when it is present. When one is missing, the skill says those features fall back to a manual alternative instead of failing silently. Without Jira, for instance, you paste PRDs and review docs in directly.